**One result type for all our Claude tools?**

*Putting together an internal style guide. Can I write "tools return `BetaToolResultBlockParamContent`" and have it hold for our C#, Go and Java teams?*

That sentence is only right for C#. Under the beta tool runner, which executes your tool code whenever Claude requests a tool, each of the three Claude SDKs has its own result type, so the guide needs three lines:

| SDK | What the tool code returns |
|---|---|
| C# | `BetaToolResultBlockParamContent`, handed back through `Task.FromResult` |
| Go | `anthropic.BetaToolResultBlockParamContentUnion` together with an `error` |
| Java | `BetaToolResultBlockParam.Content` |

The names are easy to confuse. Java nests `Content` behind a dot, and Go adds a `Union` suffix and a second return value. In C# the return statement looks like this:

```csharp
return Task.FromResult<BetaToolResultBlockParamContent>($"{a + b}");
```